Methodology for reconciling the general ledger (GL) to a subledger, for bank reconciliations and for intercompany reconciliations, including how reconciling items are categorized and aged, sits in the `reconciliation` skill of the Finance & Accounting plugin from Anthropic. Guidance on standard accrual types, the supporting documentation an entry requires, review workflows and preparation best practices is held in a separate skill of that plugin, `journal-entry-prep`.